Halfway through a draft protocol, a clinical operations lead at an academic hospital wonders how much detail about who tells whom, and when, should go into the protocol itself.

The FDA clinical protocol template in Anthropic's clinical-trial-protocol skill (anthropics/healthcare repository) divides the work. In Sections 8.3.5 and 8.3.6, the protocol describes the reporting procedures for adverse events (AEs) and serious adverse events (SAEs), including timeframes. Further details should go into a manual of procedures (MOP) or standard operating procedure (SOP). That document holds a description and a flow chart of when events are reported to oversight groups, such as a Data and Safety Monitoring Board (DSMB), safety monitoring committee or independent safety monitor, and to regulatory groups. It also states which study staff complete and sign off on the reports, and who receives notification. He keeps procedures and timeframes in the protocol and builds the flow chart for the MOP.